**Explore subagent (Claude Code 2.0.17)**

The Explore subagent was introduced in version 2.0.17 of Claude Code, Anthropic's agentic coding tool that runs in the terminal. It was powered by Haiku at its introduction, and the changelog said it would search through a codebase efficiently to save context. The same release also added Haiku 4.5 to the model selector.